Facts that might support an unpleaded count do not put that count on a civil element chart, because assessing it is a different analysis from charting the complaint as pleaded. Defenses bring their own check: the chart should record who carries the burden, which is the defendant for most affirmative defenses, or whether raising the defense moves a burden onto the plaintiff. Both rules are civil-mode guardrails in the `/claim-chart` skill of Anthropic's claude-for-legal repository.